**Claude Code setups without the session-ending tool**

Running Claude Code on Microsoft Foundry, Google Cloud's Agent Platform, Claude Platform on AWS, or Amazon Bedrock, or signing in through a cloud gateway, means Claude has no tool for ending the session. The same is true in a GitHub Actions run, a cloud session, a non-interactive run with the `-p` flag, or a session driven by the Python or TypeScript package of the Agent SDK. The tool absent from all of these is `EndConversation`.